**Q: Before I sit down for the litigation-legal setup as a solo, which documents should I gather for the house-style part? And what if I have none?**

The `/cold-start-interview` skill in Anthropic's claude-for-legal litigation-legal plugin calls these example files "seed documents." For solo house style it requests three: a recent client update letter or email, an exemplar retainer or engagement agreement (a redacted copy is fine), and a hold notice if you have issued one. If you upload no client-update exemplar or retainer, the skill has Claude make an offer: "want me to write your house-style rules up as a standalone memo you can reuse?"